Some API keys are not scoped to any workspace. With the beta Anthropic Terraform provider on the Claude API, the credential usually determines the workspace, but these keys are handled differently from provider 0.2.0 onward. Provided the key is not an Admin API key, it operates in whichever workspace the provider block gives in `workspace_id`.